An ASP.NET service writes long product comparison reports for an electronics shop. When a report is cut off with the stop reason `max_tokens`, the developer calls `SetParams()` with a larger limit and expects the loop to go around again. The loop ends anyway.

This is the defined behavior of the tool runner in the C# SDK, the beta helper that sends requests to the Messages API, runs Claude's tool calls, and repeats. A stop reason is the value on each response that says why generation ended. The C# runner continues only after `tool_use`, `pause_turn`, or `compaction`. Any other stop reason makes it exit, even if the code changed the runner's state during that iteration.

State in a C# runner should therefore be changed only when the stop reason is `tool_use`. Inside the `await foreach` body, that guard looks like this:

```csharp
if (message.StopReason != "tool_use")
{
    continue; // leave state untouched
}
```